**Stopping the shell from altering an agent's commands**

Tab characters and exclamation marks in an agent's command can be mishandled by the shell behind a worker's `bash` tool on a self-hosted Claude Managed Agents server: completion consumes tabs, and `!` is read as a history reference. A file containing `$include /etc/inputrc` and `set disable-completion on` preserves tabs, and it belongs outside the working directory so that the agent's file tools can't rewrite it there. `INPUTRC` points to that file, `histchars=` neutralizes `!`, and `HISTFILE=/dev/null` prevents reading or writing a history file:

```bash
histchars= HISTFILE=/dev/null INPUTRC="$HOME/.config/cma/worker.inputrc" \
  ant beta:worker poll --workdir "$HOME/cma-workspace"
```